The list endpoint `GET /v1/organizations/spend_limit_increase_requests` sorts Claude Enterprise members' requests for a higher spend limit with the most recent at the top. Requests from people who are no longer members of the organization are left out. `status[]` narrows the results to `pending`, `approved`, or `denied`, and `actor_ids[]` narrows them to particular requesters. List parameters repeat once per value. The endpoint belongs to the Spend Limits API and needs an Enterprise Admin API key with the `read:spend_limits` scope.

```text
GET /v1/organizations/spend_limit_increase_requests?status[]=approved&status[]=denied
```